An overnight price-comparison job already resends any unfinished response automatically, inside a `while` loop with no counter. The developer wonders whether anything guarantees the loop will end, and whether separate resume code is needed too.

The job uses web search, a server-side tool on the Claude API, and the unfinished responses carry `stop_reason: "pause_turn"`, returned when the server-side sampling loop reaches its iteration limit. A loop that already handles `pause_turn` by appending the response and sending the request again needs no separate resume block. It should still cap its resumes, for example at 5, to prevent an infinite loop. In Python, a counter set to zero before the loop is enough:

```python
if response.stop_reason == "pause_turn":
    resumes += 1
    if resumes > 5:
        raise RuntimeError("giving up: turn still paused after 5 resumes")
    messages.append({"role": "assistant", "content": response.content})
    continue
```